# Decision guide: which MCP servers and tools should a worker wrap?

Claude Managed Agents is in beta (header `managed-agents-2026-04-01`) on the Claude API and Claude Platform on AWS. With a self-hosted sandbox, your worker can act as the client of a Model Context Protocol (MCP) server and offer its tools to the agent as custom tools, which your code runs. Four questions narrow down what to declare.

**Do you operate or trust the server?** If not, leave it unwrapped. The name, description, and results of a wrapped tool all enter the model's context. They count as untrusted input, and they can sway how the agent uses its other tools, among them `bash` on the worker host.

**Do you intend the agent to use this particular tool?** Declare only those that you do. A trusted server with 40 tools, of which the agent's job involves 6, calls for 6 declarations. Custom tools default to `always_allow`, unlike the MCP toolset's `always_ask`, so give each declared tool a `permission_policy`.

**What does the tool return?** MCP content that has no counterpart in a tool result shows up as an error. A tool whose output is an audio block or a resource link falls in that group, so that content will not arrive as a usable result.

**Does the selection fit?** The ceiling for an agent's `tools` array is 256 entries. A wrapped server does not count as a single entry: each of its tools is counted separately, and the built-in toolset adds one. Six wrapped tools plus the built-in toolset make seven entries, while 256 wrapped tools plus the toolset exceed the limit by one.